Per-device token storage adds a rule to `invalid_grant` handling in Sign in with Claude (beta). Each user has at most one sign-in connection with an app, and a later sign-in with offline access ends the earlier tokens. An app that keeps separate tokens on each device should therefore leave the new offline-access sign-in for the user to start after the error, because going through it ends the tokens on that user's other devices.